**What happens to a reason over 4,096 characters**

An explanation longer than 4,096 characters has different results depending on the Claude Code version running the mod. Before v2.1.292, the hook that supplied it fails. Starting with v2.1.292, the text past the limit is cut off while the decision itself still takes effect. The two values governed this way in Claude Code mods are the `drop` reason that a hook gives and the `deny` reason for `config.set`.